**Why a month-end workbook has three sheets or four**

Whether a payroll connector is connected decides how many sheets a business sees in its month-end xlsx file from Anthropic's small-business plugin. Without that connection there are three: a profit and loss sheet (P&L), a Reconciliation sheet and an Action Items sheet. With it, a Payroll sheet joins them as Sheet 4. This workbook is one of the two files in the close packet defined by the plugin's month-end-prep skill.